**Question:** I've used the Activity Feed for a while, so I assumed that listing groups and projects in the Claude Compliance API also takes `after_id`. Am I wrong?

**Answer:** You are. The directory, project, and session endpoints paginate with an opaque `page` token, not with `after_id` and `before_id`. That covers organizations, users, roles, role permissions, groups, group members, projects, project attachments, local and remote sessions, and session messages. The token comes from the `next_page` field of the previous response, and you send it back unchanged. A malformed `page` token returns a 400 `invalid_request_error`, the same status and type as a malformed `after_id` or `before_id`, but the message is specific to the endpoint.